**Q: We deployed the Claude add-in for Office through Admin Center for the first time this morning, and five hours later nobody sees it in Excel or PowerPoint. I'm assuming that's just propagation delay and nothing is broken. Fair?**

Yes, that is a fair reading. The debug command in Anthropic's claude-for-msft-365-install plugin treats an invisible add-in as normal when the deployment is fresh and less than 24 hours old, because Microsoft's SLA for first-time deployment visibility is 24 hours. That figure applies to first deployments only. Updates to an add-in that is already deployed can take up to 72 hours to reach users.